**Q: I assume that if an alert or an agent produces an intent.md under Anthropic's AI-native SDLC playbook, it gets committed without anyone looking at it. Correct?**

A: No, a person still checks it. An intent.md is the markdown proto-spec that kicks off the development process, and the playbook lists three routes by which it can enter: someone has an idea, a ticket is filed, or an incident is surfaced via an alert. The steps are the same regardless of whether the intent originates from an event trigger or an agent. The product owner reviews the agent-written intent.md and corrects it before it is committed.